Version 4 of an existing agent can be listed as a subagent in the Claude Managed Agents beta with `{"type": "agent", "id": "agent_def456", "version": 4}`. When no version is needed, a plain ID string like `"agent_abc123"` is also valid, and `{"type": "self"}` is the third option. Up to 20 such entries go in the optional `predefined_agents` list, which both `subagents` and `workflows` accept when enabled in a `multiagent_20261001` config.